Reviewing how leads are captured in HubSpot involves the forms themselves, their lead capture conversion, their consent fields and the mapping of campaign sources. An audit of these four items is what one Agent Skill in the Claude marketplace plugin HubSpot Skills - Automations.app is listed as doing. The skill's name is hubspot-forms-and-lead-capture.